**I practically live in Office and Outlook. Is it true I can get sales work from Claude without leaving them?**

Yes, that matches how Anthropic describes Claude for Microsoft 365 on its Claude for sales page. Without leaving Microsoft Office 365, sellers can get proposal decks in the team's template with editable charts, quota and comp models with real formulas, and RFP responses with tracked changes. Anthropic also says that context carries across the apps and your Outlook threads.